A workspace admin on an eligible plan is asked by colleagues when they can start having Claude on their video calls. Before she answers, she wants to know whether anything besides the plan could rule them out.

Something could. Claude Meetings, which Anthropic began rolling out in beta on Team and Enterprise plans in November 2026, isn't available to some organizations while it's in beta. Anthropic names three cases: organizations with zero data retention (ZDR), with HIPAA-ready configuration, or with customer-managed encryption keys (CMEK). The list is introduced with "including," so those three may not be the only exclusions. She should check whether her organization has any of them; if it does, the beta isn't available to it.